A score went up for the third version of a Claude-powered astronomy-club newsletter writer, and the club secretary wants to see what was altered. The developer clicks that version's row in the report, and a panel slides open with nothing inside.

That panel is the diff drawer of the claude-api skill's full eval viewer. When an eval has more than one variant (a tested version of the app), every non-baseline row in the Summary table opens one, and it should hold a diff and a rationale for the change. The drawer is empty when the variant lacks its `change.md` / `change.patch` files. The developer supplies those files for the third variant and rebuilds `report.html`. Before handing the report to the secretary, she clicks each non-baseline row in turn to confirm that all of the drawers show content.